When a contact posts or replies in a community, the likely reason is a question, a problem or an idea, and that makes the post a high engagement signal. When a contact registers for an event or attends one, the action signals strong engagement and also intent. Both interpretations belong to the activity signals table of the Contact Signals guide, which the partner-built Common Room plugin for Claude keeps in its contact-research skill.